"The plugin's name is unique, so what is conflicting?" asks an engineer at a bicycle manufacturer, whose warranty-claims plugin was refused with a `409` by the Plugins API, which serves Claude Enterprise organizations.

The clash is one level down. The error code `skill_name_taken` appears when the plugin is in the library marketplace and a skill inside it has the same name as an organization skill. `error.details.skill_name` tells the engineer which skill is the duplicate.

There are two ways past it. One is to retry with an upload, or a version, that contains no skill of that name. The other is to remove the organization skill in claude.ai. A taken plugin name is a separate case with its own `409` code, `plugin_name_taken`, so the publishing script should branch on `error.details.error_code` and not on the status alone.